Priya leads engineering at a small legal-research startup, and her team follows a simple rule: nothing that customers depend on gets built on an interface still marked as beta. She had been holding back work that touches uploaded files, skills and user administration on Anthropic's platform for that reason.

Anthropic's changelog settles her question. The entry, titled "Files API, Skills API, and Enterprise user management are now out of beta", announces that all three left beta. In Anthropic's words, "you can build on all three as stable APIs."

For Priya, the rule no longer blocks any of the three. She can move the Files API work, the Skills API work and the Enterprise user management work onto her team's roadmap together, since one announcement covers them all.